An internal IT help desk bot runs on self-hosted Claude Managed Agents. Most employees ask quick questions that need no tools, yet sandboxes, the environments that some tool calls need, are starting for nearly every conversation.

The setting `scheduler.sandbox_claim` (`CMA_SCHEDULER__SANDBOX_CLAIM`) determines when a worker can start a session's sandbox. Its default, `immediate`, allows that as soon as the session is created. This gives the first tool call the shortest wait, which suits products whose sessions nearly always use the sandbox.

The other value, `tool_call`, holds off until the session's first tool call that needs the sandbox. A session that never makes such a call uses no sandbox at all. For the help desk bot, setting `scheduler.sandbox_claim` to `tool_call` in the YAML settings file removes the unused sandboxes, and sessions that do need one give up the shortest first-call wait.